Before a fitness app learns anything about a person logging in with a Claude account, the person sees the app's name and a list of what it wants. An account identifier is on that list, while name and email address appear only when the app has requested them. Approval sends the browser back to the developer's server, and the app gets the approved details without the person's Claude credentials. The screen is Claude's approval page, a step in signing in with Claude (beta).